**Which session identifier to use in Claude Code's OpenTelemetry data**

Exported Claude Code telemetry can carry two session identifiers. The one that changes when a user runs `/clear` is Claude Code's own ID, reported as `session.id`. The one that matches `CLAUDE_CODE_REMOTE_SESSION_ID`, and exists on sessions in a cloud environment, is reported as `ccr.session.id`. To tell cloud sessions apart, group or filter on `ccr.session.id` rather than `session.id`. Both identifiers are included by default, because the variable that governs them, `OTEL_METRICS_INCLUDE_SESSION_ID`, defaults to true.